Values in config.json arrive as strings through jsoncpp's `.asString()`, and two of them are converted before use in a Windows Zoom Meeting SDK app: the JWT becomes a `std::wstring` for the SDK, and the meeting number passes through `std::stoull`.

```cpp
sdk_jwt = std::wstring(jwt.begin(), jwt.end());
meeting_number = std::stoull(meetingNum);
```

Parsing itself uses `#include <json/json.h>` and streams a `std::ifstream` into a `Json::Value`. If the file is absent the program prints "config.json not found", and a failure prints "Error parsing config.json: " with the exception text. This is the sample `LoadConfig()` function from the Zoom plugin's Meeting SDK Windows reference.